**Zero commits from a busy team**

*Our organization has customer-managed encryption keys turned on. The Claude Enterprise Analytics API shows zero lines of code and zero commits for people I know ship with Claude Code daily. Bug?*

That result is expected. For organizations that use customer-managed encryption keys, Anthropic leaves some details of Claude Code and Cowork use out of usage analytics to protect your data. In user activity, three fields in `claude_code_metrics.core_metrics` are affected:

- `lines_of_code`, the lines added and removed, can be zero.
- `commit_count` can be zero.
- `pull_request_count` can be lower than the real number of pull requests.

Don't use these numbers to measure how much your organization uses Claude Code while it uses customer-managed encryption keys.